The URL `https://token.actions.githubusercontent.com` is the `issuer_url` in the example 200 response of the Claude API's beta Get Federation Issuer endpoint, and the same response gives `"github-actions"` as the `name`. An `issuer_url` has to equal the `iss` claim of the JWT exactly. Together these values show a federation issuer, a trusted external OIDC identity provider, registered for GitHub Actions.